`AttributeError: 'Beta' object has no attribute 'prompt_caching'` is an error from the Anthropic Python SDK. It typically appears after you upgrade the SDK or when you run an outdated code example. Claude's prompt caching is available on `client.messages`, with no beta prefix, so the fix is to change the method being called.

Instead of:

```python
client.beta.prompt_caching.messages.create(**params)
```

Use:

```python
client.messages.create(**params)
```